The Miro plugin for Claude Code comes with four suggested prompts in its marketplace listing. They are "Summarize the board [board URL]", "Create a flowchart for the login flow", "Extract specs from the board" and "Review PR 123 on the board". Each is a natural-language request to try after connecting a Miro workspace.